A team tuning a Claude API summarizer wants to keep or discard prompt edits based on scores from a grading model. First, someone should label a few dozen outputs by hand, independently of that model, and the team should compare the two sets of verdicts and publish the match rate. A result far short of roughly 90% on unambiguous cases sends the grading prompt back for revision before it guides any edit. This check is called calibrating the LLM judge against human labels.